The guest count for a wedding has changed, and a catering planner's agent still has the old headcount spreadsheet attached. The developer wants a "remove" button beside each attachment, and is unsure which ID goes where, since both the attachment and the conversation have one.

In Claude Managed Agents, a file attached to a session is a session resource, and the Claude PHP SDK detaches it through the beta `resources->delete()` method:

```php
$client->beta->sessions->resources->delete($resource->id, sessionID: $session->id);
```

The positional argument is the resource ID, the `sesrsc_` value that `$client->beta->sessions->resources->add()` returned when the spreadsheet was attached. The session ID goes in as the named argument `sessionID:`. This differs from `add()` and `list()`, which both take the session ID positionally, so the button's handler has to know both IDs and put the resource ID first.